Model answers from a camping-gear shopping helper sometimes contain links to remote product photos. The developer embeds those answers in a custom page for an eval built with Claude's eval and hillclimb workflow, and wants the browser itself to refuse any outside load.

Custom pages in that workflow carry one exact policy in a `Content-Security-Policy` meta tag:

```html
<meta http-equiv="Content-Security-Policy"
      content="default-src 'none'; script-src 'unsafe-inline'; style-src 'unsafe-inline'; img-src data:">
```

With this tag in place, nothing embedded in the page can load anything from the network. Inline scripts and inline styles are allowed, so the page's own code still works. Images have `data:` as their only permitted source, which means any picture the developer wants to show, such as a plot of scores, is inlined as a `data:` URI rather than referenced by address.